The Join Meeting Pattern for the Electron Meeting SDK, part of the partner-built Zoom plugin in Anthropic's knowledge-work-plugins GitHub repository, pairs its five-step join flow with three operational checks. The first of them states: "Validate meeting number format before SDK call." The meeting number is one of the inputs that the app collects in the first step of the flow, alongside the display name and the passcode/credential strategy, and its format is to be checked before the SDK is called.